The report produced by `/vendor-ai-review`, a skill in the ai-governance-legal plugin of anthropics/claude-for-legal, is titled "Vendor AI Review: [Vendor Name]". It records the document reviewed, the review date, the use case(s) and the governance tier (Standard, Elevated or High). Six headings follow: Bottom line, Term-by-term, AI addendum status, AI policy consistency, Recommended redlines and "If they won't move." Bottom line takes two sentences to say whether deployment can proceed under the terms and what has to change first, then counts issues by 🔴🟠🟡🟢 severity.